# Design note: how organization settings shape Cowork projects

This note is for teams whose organization deploys Claude Desktop with its own model provider. Several behaviors of Cowork projects depend on what the organization has set.

**Project coordinator on.** Projects have threads, in which Claude does pieces of work. Claude opens the conversation in the chat of a user's first project, unless the user writes sooner. For a project with a goal, files from the computer, or a linked folder, Claude reads the files and then offers up to four pieces of work or asks what it needs to know. For a project that has nothing but a name a few seconds later, it asks what the user would like to start with.

**Project coordinator off or unable to run.** **Free up space** in Settings deletes threads. In most cases it keeps their files with the project first and skips a thread whose files can't be kept just then, though it doesn't report files that were left out. While the coordinator is off or can't run, for example because the organization has turned projects off, the files are deleted with the thread. Users should copy the files they need beforehand.

**Set up for HIPAA.** With the GitHub connector set up, threads normally follow the pull requests they opened. In an organization set up for HIPAA, they do so only after the user has turned on **Auto-fix pull requests**, or when the user asks.

**Code tab off.** No **Auto-fix pull requests** switch exists. The user can ask Claude in the thread to stop following.

**Spend limit in the Claude apps gateway.** A user who reaches it sees a card in the chat and can ask for more from a notice above the message box.